Memory files can remain on an operator's disk after a self-hosted Claude Managed Agents worker is killed. Removing them is part of teardown, so a worker that tears down normally clears them and a killed one does not. The leftovers are the working copy of the session's Anthropic-hosted memory stores, downloaded by the Python, TypeScript or Go `EnvironmentWorker`. Look for them under `/mnt/memory/`.